**Which part of the code review can be skipped?**

When preparing a harness for preserved thinking on Claude Haiku 5.5, the regex scan (`prefix_diff.py --scan`) may be left out. A person still has to read how prompts are assembled and tools declared, how history is managed, what gets injected, how modes switch, whether tools are listed in the prompt, how conversations persist and resume, how `thinking` blocks are handled, and how sessions are keyed. That by-hand checklist is mandatory for the Claude API migration, with or without scan leads.